**Self-test: Managed Agents on Claude Models on Google Cloud (Anthropic managed)**

These exercises concern the Anthropic-operated Claude API reached through a Google Cloud project. Try each one before reading its answer.

**1. A company with agents in its existing Anthropic organization completes setup. Will the Google Cloud client see those agents?**
It will not. Setup makes a new, separate organization. Managed Agents resources remain in the old one, as do files, skills and batches, and neither workspaces nor Console settings are transferred.

**2. A session is doing unwanted work. An administrator revokes the access of the identity that created it. What happens, and what should be done?**
The session goes on running. It is stopped by a `user.interrupt` event sent by itself. Archiving or deleting the session comes afterwards, once it is `idle`.

**3. A deployment runs on a nightly schedule, and its creator lost access this afternoon. Does tonight's run take place?**
Losing access does not prevent it, since a deployment does not look at its creator's access again for each scheduled run. Pausing or archiving the deployment is what stops it.

**4. An architecture draft reaches internal tools through MCP tunnels. Can it be built on this platform?**
Not as drafted, because MCP tunnels are unavailable here.

**5. The team wants self-hosted workers and plans to follow the environment-key steps and start a pre-built worker. What is wrong with the plan?**
Both parts are inapplicable on this platform. Developers write the self-hosted worker themselves, so the schedule needs time for that work.